**What to write when allowing an MCP tool**

To refer to an MCP (Model Context Protocol) tool in the Claude Agent SDK's `allowedTools` option or in an MCP permission rule, use its full name rather than the short one. Begin with `mcp`, add two underscores and the name under which the server was registered (its `mcpServers` key, for instance), then two more underscores and the tool. With the key `db` and a tool called `query`, the result is `mcp__db__query`. The general form is `mcp__<server-name>__<tool-name>`.

```python
allowed_tools=["mcp__db__query"]  # Python
```